**`ANTHROPIC_CUSTOM_HEADERS` and approval in Claude Code**

`ANTHROPIC_CUSTOM_HEADERS` became subject to approval in certain cases with Claude Code 2.1.251, dated August 28, 2026. Two conditions defined those cases. The value came from managed settings or project settings, and it set a header in one of four categories: credential, org/tenant, routing, or API behavior. `Authorization` and `Host` are examples of headers that triggered the approval requirement.